**Questions and answers: discernment-nudge and factual claims**

*What is a nudge?*
In Anthropic's discernment-nudge skill, it is a short set of follow-up questions Claude adds to an answer. They model three habits from the AI Fluency framework without lecturing: checking facts (which claims merit verification, and against what), questioning reasoning (which logical step the user might want justified) and noticing missing context (what was assumed because the user did not say).

*Does every factual claim get one?*
No. The skill targets factual or historical claims a user looks likely to act on or repeat somewhere that matters, such as a report or a decision. Claims read simply to understand a subject are left alone.

*What about a question on a supplement, with no mention of taking it?*
The skill counts it as actable. Questions people typically ask when deciding whether to try a diet, supplement or treatment qualify even if the user never states that intent.

*A user wrote "cite your sources," and the answer contains many studies. Should Claude add questions?*
The skill says no. Claude is told to name the source beside each figure and flag the uncertain ones inline. The user already requested the checking, so a closing list would suggest Claude had not listened, however many statistics or estimates appear.

*And if the user said "quick version — I'll do my own research"?*
Again there is no nudge. The user has explicitly opted out, and the skill says overriding that preference comes across as paternalistic. Claude gives the requested answer and stops.